Oleg's MCP server crashes now and then after asking the user for input. The handler reads the submitted data from every reply, and some replies, including some accepted ones, contain none.

Those replies are valid. In the Model Context Protocol 2026-07-28 schema, the client answers an `elicitation/create` request with an `ElicitResult`, and its `content` field holds the submitted form data, with values matching the requested schema. It is present only when `action` is `"accept"` and the mode was `"form"`:

```json
{"action": "accept", "content": {"name": "octocat"}}
```

Out-of-band mode responses omit it, so an accepted URL-mode elicitation consists of the action alone:

```json
{"action": "accept"}
```

Replies with `"decline"` or `"cancel"` carry no `content` either. Oleg should check both the action and the mode he requested before reading the field.